# Troubleshooting: IP allowlist endpoints refuse access (401, 403, 404, 429)

Applies to `GET` and `POST /v1/organizations/ip_allowlist` in the Claude Admin API, a beta that requires `anthropic-beta: admin-ip-allowlist-2026-10-22`.

**401.** The credential is missing or invalid, it is scoped to a workspace, or it was created for a parent organization and not in one of its organizations. Use a credential for the organization whose list you want.

**403 with no code.** Either the Enterprise Admin API key lacks the scope, or the role of the linked account can't manage the allowlist. Switch to a credential that has the access.

**403 with a code in `error.details.error_code`:**

| Code | Meaning | Fix |
| --- | --- | --- |
| `ip_not_in_allowed_range` | The allowlist is on and excludes your address | Call from a listed address, or retry later if its range was just added |
| `sandbox_egress_restricted` | The call left a Claude sandbox with restricted network access | Send it from outside the sandbox |
| `ip_allowlist_changes_disabled` | Anthropic sets the list, so it is readable but not replaceable | Contact Anthropic support |

**404.** The URL can be correct and still return this. Check whether the beta header is missing, whether the access token lacks the `org:admin` scope, and whether the credential matches your organization type. Individual Claude Console accounts also get 404, as do organizations that can't use these endpoints. If the header and credential are right and it persists, contact support.

**403 or 404 under a cloud platform.** The endpoints aren't available for organizations that a cloud platform manages.

**429.** You passed 300 reads or 60 writes per minute for the organization. These budgets are separate from those of other Admin API endpoints, and writes that change nothing use them up too. Wait for the time given in `retry-after`.